# Test plan: a Claude Fable 5.1 agent on Google Cloud

**Background.** Claude Fable 5.1 (`claude-fable-5-1`) succeeded Claude Fable 5 on September 1, 2026, for long-running agentic coding, knowledge work, and research. Its launch platforms were the Claude API, Claude in Amazon Bedrock, Claude Platform on AWS, Claude in Microsoft Foundry, and Claude Models on Google Cloud (Google managed), the target of this plan. The model requires 30-day data retention, as Claude Fable 5 does, and zero data retention needs express authorization from Anthropic.

**Test 1: change effort midway.** Per-message effort began as a Claude API beta on September 1, 2026, and reached Google Cloud on September 3, 2026, for Claude Fable 5.1, Claude Mythos 5.1, and Claude Opus 5.

- Steps: send the `mid-conversation-output-config-2026-07-01` header, the same on both platforms, and add a `role: "system"` message with `output_config.effort` inside `messages`.
- Expected: later turns run at the new effort and the prompt cache is preserved.

**Test 2: edit history, then replay thinking.** On Claude Fable 5.1 the API checks that nothing before a thinking block (the model's reasoning from an earlier turn) has changed.

- Precondition: find the date of first use of any Claude model on this platform. The 400 error applies to accounts new on or after August 31, 2026, and on Claude Models on Google Cloud (Google managed) and Amazon Bedrock that goes by first use there.
- Steps: alter `system`, `tools`, or an earlier message, then replay the block.
- Expected for a new account: a 400 error.

**Related control.** The `thinking-binding-controls-2026-08-01` beta header enables `prefix_mismatch_behavior`, which selects between rejecting and dropping blocks that fail this check.